# Worked example: changing and later retiring an organization plugin in Go

An administrator maintains one plugin with the beta `client.Beta.Organization.Plugins` service of the Anthropic Go SDK. She holds two strings. `pluginID` identifies the plugin, and `target` is the value that fills `{target}` in an installation setting's path.

Her first session reads the plugin, updates it and updates one installation setting.

```go
p := client.Beta.Organization.Plugins
current, err := p.Get(ctx, pluginID, getParams)
updated, err := p.Update(ctx, pluginID, updateParams)
setting, err := p.InstallationSettings.Update(ctx, target, settingParams)
```

`Get` (with `anthropic.BetaOrganizationPluginGetParams`) sends GET /v1/organizations/plugins/{plugin_id}, and `Update` (with `anthropic.BetaOrganizationPluginUpdateParams`) sends POST to the identical path. Both `current` and `updated` are `*anthropic.BetaPlugin`. The third call switches its string argument from the plugin ID to the target. With `anthropic.BetaOrganizationPluginInstallationSettingUpdateParams`, it sends POST /v1/organizations/plugins/{plugin_id}/installation_settings/{target} and yields `*anthropic.BetaPluginInstallationSetting`.

In a later session she removes that setting and deletes the plugin.

```go
removed, err := p.InstallationSettings.Remove(ctx, target, removeParams)
deleted, err := p.Delete(ctx, pluginID, deleteParams)
```

Both calls use DELETE, yet their names, arguments and results differ. For an installation setting the method is `Remove`. It takes the target and `anthropic.BetaOrganizationPluginInstallationSettingRemoveParams`, uses the setting's path and returns `*anthropic.BetaDeletedPluginInstallationSetting`. For the plugin itself the method is `Delete`. It takes the plugin ID and `anthropic.BetaOrganizationPluginDeleteParams`, sends DELETE /v1/organizations/plugins/{plugin_id} and returns `*anthropic.BetaDeletedPlugin`. The snippets omit error checks, which real code would place after each call.